**Troubleshooting Claude for PowerPoint: missing add-in, failed deployment, lost history**

**The admin deployed the add-in, but a user does not know where to open it.** After a deployment through the Microsoft 365 Admin Center, the user activates the Claude add-in and then signs in. On Mac the path is Tools, Add-ins. On Windows it is Home, Add-ins.

**The add-in does not appear for users.** Check whether the organization has disabled "Let users access the Office Store", because admin-deployed add-ins may stay invisible in that case. The workaround is deploying the custom manifest XML file, available at https://pivot.claude.ai/manifest-powerpoint.xml, which the administrator should save somewhere secure.

**The manifest was deployed, and Claude is still absent.** A manifest deployment can need as long as 72 hours to reach assigned users, and a PowerPoint restart may be necessary. Once it arrives, Claude is in the Home ribbon, and users sign in with their Claude credentials the first time.

**Deployment fails on the Integrated apps page.** That page does not recognize admin roles activated through Microsoft Entra Privileged Identity Management (PIM). It is a known Microsoft issue with tracking ID 11126536. Switch to an admin account whose required role is permanently active instead of PIM-eligible. Individual users remain able to install the add-in on their own.

**A user has an older Mac.** Claude for PowerPoint on Mac needs macOS 13.3 or later. Anyone on an earlier macOS release should use PowerPoint on the web in a current browser.

**Chat history and uploaded skills are gone on Windows.** Some users saw this in the Claude add-in after the September and October 2026 Microsoft 365 updates on Windows. Anthropic reported that it was working on a solution with Microsoft.